The `sentry-autofix/` quickstart for Claude Managed Agents turns a new Sentry issue into a pull request. A signed Sentry webhook starts one session per issue. Through the Sentry MCP server, using an `mcp_oauth` vault credential, the agent reads the stack trace and Seer's root cause analysis, then reproduces the bug with a failing test in the mounted repository and pushes a branch. The host opens the pull request through a custom tool, so the repository, base branch and `Fixes` issue link are never the agent's to choose. Once the pull request is open, the host removes the session's push access.